**Coming from stateless request/response APIs. With Claude Managed Agents and a mounted GitHub repo, is anything kept, and which endpoints does that concern?**

Yes, something is kept. A Claude Managed Agents session is a stateful resource, and mounting a GitHub repository doesn't alter that. The session's transcript persists until you delete it, so removing it is your job. The data-handling terms for this beta feature apply to three endpoints:

- `/v1/agents`
- `/v1/sessions`
- `/v1/environments`

Under the same terms, the feature isn't eligible for zero data retention (ZDR), apart from self-hosted Managed Agents under Legacy ZDR. It also isn't eligible for HIPAA, which holds for all Managed Agents sub-features.